**Hiding a built-in tool from Claude**

Denying a tool's calls and hiding the tool are two different outcomes in the Claude Agent SDK. A denied call is one that Claude requested and that was refused. A hidden tool has its definition taken out of the request altogether. To get the second outcome for a built-in tool, put its plain name, without any parenthesized pattern, in the deny list. For the shell tool, that means adding `"Bash"` to `disallowedTools` in TypeScript, or writing `disallowed_tools=["Bash"]` in Python.